# Porting notes: habits to recheck when adding signing in with Claude

Developers who have built other sign-in integrations often bring assumptions along. Compare each habit below with how signing in with Claude (beta) behaves.

**Habit: force a fresh login with a parameter.** Neither `prompt=login` nor `max_age` makes the person sign in to Claude again. The `auth_time` claim tells the app when they last signed in.

**Habit: treat every listed option as something the app receives.** The discovery document, which lists the sign-in configuration, names both `public` and `pairwise` under `subject_types_supported`, yet your app always receives a pairwise `sub`. In the same way, `id_token_signing_alg_values_supported` names `ES256` and `RS256`, and your app uses one of them.

**Habit: choose among many flows.** The lists are short. The response type is `code`, the response mode is `query`, the code challenge method is `S256`, and the grant types are `authorization_code` and `refresh_token`. The field `authorization_response_iss_parameter_supported` is `true`.

**Habit: copy every parameter from a nearby example.** Omit `connection_type`, `connection_auth_target`, and `user_profile_id`, because sign-in has no use for them. When a request has only sign-in scopes (`openid`, `email`, `profile`, `offline_access`) and no `connection_type`, the approval page doesn't ask the person to pick an organization. Every other request, Linked billing included, needs one of the person's Claude organizations.

**Habit: trust the general reference over the specific one.** The general OAuth endpoints and parameters reference covers what sign-in has in common with Linked billing: endpoints, client authentication, token requests, lifetimes, and redirect URI rules. It also lists the billing scopes that Linked billing uses. Wherever it differs from the sign-in rules, including on refresh, a sign-in request follows the sign-in rules.